**From Cloud KMS key to an ID that Anthropic accepts**

Creating a key in Cloud KMS and granting the EFS key service access to it leaves one step before the key can be saved with a project's Enterprise Frontier Safeguards (EFS, beta) settings on Google Cloud. Those settings refer to the key by an ID with the `ekey_` prefix, so the key has to be registered and the ID kept. Signed in with admin access, a Python developer gets that ID from `external_keys.create`:

```python
client = anthropic.Anthropic()
key = client.organization.external_keys.create(
    display_name="efs-google-cloud-us",
    provider_config={
        "type": "gcp",
        "key_name": "projects/KEY_PROJECT_ID/locations/LOCATION/keyRings/KEY_RING/cryptoKeys/KEY",
    },
)
print(key.id)
```